**Troubleshooting: Delete External Storage returned an error**

This entry covers failures of `DELETE /v1/organizations/external_storage/{external_storage_id}`, the beta Delete External Storage endpoint of the Claude API. Start by reading `error.details.error_code` in the response body, which is where the endpoint puts its own error codes. The general HTTP errors of the Claude API can also come back from this call.

**`external_storage_in_use` (HTTP 400).** The External Storage is `active` or `draining`, so the delete didn't erase it. The error message says what to do next. Take extra care if the storage is `draining`, since your delete may have started a removal that can't be undone. Get the storage and read `status.removal_started`. If it is true, send the delete again later to finish the removal.

**`external_storage_in_workspace_policy` (HTTP 400).** An Enterprise Frontier Safeguards workspace policy lists this External Storage as allowed storage. The storage can't be deleted for as long as the policy lists it, so repeating the same request in the meantime doesn't help.

**`invalid_storage_arn` (HTTP 400).** This is the third code that arrives with status 400. Because three codes share that status, the status alone doesn't tell you which case you have.

**`sandbox_egress_restricted` (HTTP 403).** Among the endpoint's four specific codes, this is the only one that comes with a 403.